**Q: Of the Claude API latency options that cost me something, which one leaves the model's ability untouched?**

Fast mode does. You select it with the `speed` field on a request, and the same model keeps doing the work, so faster output is paid for in dollars rather than capability. That is why it comes first among the tradeoff levers. The rest of that group (effort, model choice, turning thinking off, and limits on the longest task) exchange dollars, capability or answers for seconds. Check the Fast Mode documentation for what it speeds up and what it can't be combined with. Then measure it on your own workload and run your eval, the scored set of test tasks, since no latency change skips that step.